`source` is a read-only nested attribute of the `anthropic_rbac_role` data source in the Anthropic Terraform provider. It reports whether the RBAC (role-based access control) Role is built-in or custom, using two nested attributes, `source.built_in` and `source.custom`. The schema attaches a warning: "More values of `type` may be added, so do not treat every role that is not `built_in` as `custom`."